A `503` has different causes on the two lists of a Claude Tag Bundle in the Claude Tag API (beta, Claude Enterprise organizations only). For repositories, GitHub failed or refused Claude's requests, or Anthropic couldn't complete a check. For plugins, Anthropic couldn't read the list or complete a check. If the repositories error doesn't clear, stop retrying and confirm that no GitHub organization in the Bundle blocks Claude's GitHub App, for example through an IP allowlist.